What would today's world look like if, back in 1925, women had earned as much as men and been equally represented in the economy and politics? A founder named Janine wanted to model that scenario. Pacific Community Ventures, working through its Radiant Data Hub program, used Claude to help connect historical economics research into data-backed headlines. Those headlines stood behind the national campaign of Janine's organization, Sheconomy, as Chief Data Officer Sachi Shenoy recounted in June 2026.